**Q: My Claude Code agents send messages to other agent sessions while in auto mode. I assumed those messages skip the permission checks, since they're only text. Do they?**

They don't skip them, starting with Claude Code 2.1.222. That release improved auto mode safety so that messages sent to other agent sessions through `SendMessage` are evaluated by the permission classifier, the check that auto mode uses for permission decisions. The timing matters: the evaluation takes place before dispatch, so the classifier looks at a `SendMessage` message before it leaves for the other session.